`api.workos.com` and `sso.claude.com` are extra hosts needed to complete Claude Code's `claude auth login` with single sign-on (SSO). Allow egress to them from the machine where your browser runs. `auth.workos.com` must be allowed as well if the redirect URI or the Assertion Consumer Service (ACS) URL in your identity provider's SSO settings for Claude is on that domain. This applies when signing in for a self-hosted environment, which is in public beta on Team and Enterprise plans.